To compare used cars side by side, a marketplace developer pastes the same blank XML block into the Claude prompt once per vehicle. Prompts balloon when a shopper picks several cars.

The repetition can go, because a single example format can define the structure for multiple items. Anthropic's market-intelligence example shows one `<competitor>` template holding `<name>`, `<overview>`, a nested `<swot>` (strengths, weaknesses, opportunities and threats) and `<strategy>`. The prompt then asks for two competitors, AcmeGiant and AcmeDataCo, and the sample reply contains two blocks, each built like the template.

The car prompt can follow suit:

```text
Output following this example format:

<car>
  <name>Model name</name>
  <overview>A 50-word summary.</overview>
  <tradeoffs>
    <pros>- Bullet points</pros>
    <cons>- Bullet points</cons>
  </tradeoffs>
</car>

Now, analyze the hatchback and the sedan using this format.
```